**List Tunnels and Get Tunnel**

List Tunnels and Get Tunnel are two GET endpoints in the Claude API's organization MCP Tunnels group, and both are deprecated. List Tunnels uses the bare collection path. Get Tunnel adds one path segment, `{tunnel_id}`, a placeholder for the ID of the tunnel being requested.

```
GET /v1/organizations/tunnels
GET /v1/organizations/tunnels/{tunnel_id}
```

The first line is List Tunnels and the second is Get Tunnel.